Claude in Chrome conversations do not map to a single record type in the Compliance API. A given conversation can be a local session, a remote session, or a chat. Local sessions are those on users' machines, and remote sessions are mainly those in Anthropic-managed cloud environments. Session coverage of Claude in Chrome, offered to Claude Enterprise organizations, is in beta.